Two weeks after mailing a payment demand, a lawyer at a construction firm learns of another unpaid invoice and is tempted to open the original file and add a paragraph. The README for the `demand-letters/` folder in the `litigation-legal` plugin, part of Anthropic's claude-for-legal repository, rules that out: "Never overwrite a sent draft." If a letter was sent and needs revision, for example a supplemental demand like this one, he starts a new file, `draft-v2.docx`, and leaves `draft-v1.docx` as it went out. The README's reason is that the history of versions is itself a useful record. His letter's folder then holds both files, one showing what the counterparty first received and one holding the revised demand.